**A stream without duplicates, a bill for every request**

A long Claude turn streams to the application with no pre-pause text shown twice and ends as a single response, yet the API charges for each request behind it. The Anthropic SDK produces this when its auto-resume helper is set and the call goes through the beta messages interface: `$client->beta->messages` (PHP), `client.beta().messages()` (Java, Rust), `client.Beta.Messages` (C#, Go) or `client.beta.messages` otherwise. The SDK also adds the beta header and turns on the feature itself, Resumable Messages, which is in beta.